**One signing path for Zoom meetings and Video SDK sessions**

Supporting both Zoom meetings and Video SDK sessions in RTMS means signing with different identifiers, because meeting payloads provide `meeting_uuid` and Video SDK payloads provide `session_id`. A single fallback expression covers both cases in the RTMS troubleshooting guide of the partner-built Zoom plugin:

```javascript
const idValue = payload.meeting_uuid || payload.session_id;
const signature = generateSignature(clientId, idValue, streamId, clientSecret);
```

`generateSignature` receives the clientId, the chosen identifier, the streamId and the clientSecret, in that order, with the identifier stored in `idValue`.